**The `details` object in a project tags error**

`details` sits inside `error` in the standard error shape, and its `error_code` field names the cause of many `400` and `403` errors from the Claude Admin API's project tags endpoints (beta). Most other errors, including `404` errors, come without a `details` object, so check that it exists before reading it.

```json
{
  "type": "error",
  "error": {
    "type": "invalid_request_error",
    "message": "tags: every key must name a tag key defined in claude.ai's settings",
    "details": {
      "error_code": "unknown_tag_key"
    }
  },
  "request_id": "req_018EeWyXxfu5pfWkrYcMdjWG"
}
```